**An app with nothing to open after a restart**

A field inspector restarts Claude Desktop when prompted and finds nothing to work in. Last month he used Cowork, even though his admin had switched every desktop product off.

Claude for Government release 2026.11.05.1 made this breaking change. It affects members who have **Chat in Claude Desktop**, **Cowork in Claude Desktop**, and **Code in Claude Desktop** all off and no **Claude Desktop home** chosen, where **Separate settings** counts as none. Claude Desktop 1.52386.0 or later kept Cowork on for them until November 9, 2026, 00:00 UTC (November 8, 7 PM Eastern). From then they may be asked to restart, after which the app has nothing to open. Earlier Claude Desktop versions keep Cowork on.

His admin should review those settings and either turn on a product he needs or choose a **Claude Desktop home**.